Token use and tool activity for one benchmark question are spread over many Claude Messages API responses, so they have to be accumulated turn by turn. The Claude Cookbook's Python agentic search harness sums input, output and cache-read tokens from every response's `usage` and tallies `server_tool_use` blocks as its tool-call count. It stops after at most 100 turns unless `max_turns` is changed. The function that does this is `sample()`, whose signature and counters are shown here.

```python
def sample(question: str, *, max_turns: int = 100) -> dict:
    usage = {"input_tokens": 0, "output_tokens": 0, "cache_read_input_tokens": 0}
    tool_calls = 0
    for turn in range(max_turns):
        ...
```